`Sessions stay for a folder with a similar name` is a message from Claude Code's `claude purge` command, which clears local data. It means that the purge kept the sessions belonging to another folder whose name resembles the current project's. The message names that folder. Purge it only if it is this project's old path:

```bash
claude purge <path>
```

If the named folder is anything other than a former location of this project, leave it alone.